**Q: Does the Claude Managed Agents reference custom tool loop check that an approval really came from my user?**

It does not look at the sender. In the Python reference loop, the first processed `user.tool_confirmation` event for a call is the decision, no matter who sent it. A confirmation that is only queued doesn't count yet, since the server can still drop it. The event looks like this:

```python
{
    "type": "user.tool_confirmation",
    "tool_use_id": call.id,
    "result": "allow" if approved else "deny",
}
```

The security consequence is direct. A script able to use an API key, a Claude API access token or a self-hosted worker's cloud credentials can send such an event and approve its own call. Keep all three kinds of credential out of the script's reach.